**Q: I'm new to memory stores on Bedrock. When I redact a version, do I just get an empty "OK" back, or is there something in the response?**

You get an object back. The beta Redact a Memory Version endpoint of the Claude API on Amazon Bedrock returns a `BetaManagedAgentsBedrockMemoryVersion`. That object represents one entry in the history of a memory on Amazon Bedrock, and it records a single change along with who made it. In Anthropic's sample 200 response, the object has `type` set to `"memory_version"`, the kind of change appears in `operation` (`"created"` in that sample), and the author of the change appears in `created_by`. The object also has a `redacted_at` field, which is the one to read when you want to know whether a version was redacted.